The RailCore connector for Claude handles three common questions about Indian Railways trains in motion and on the timetable. A user can ask where a train is right now, which trains leave a station in the next few hours, or which trains run between two places on a given date. Live positions can lag by a few minutes, and every answer says when it was last updated.